`option.WithTracerProvider(provider)` is a client option in the Anthropic Go SDK. It hands a specific OpenTelemetry tracer provider, the object that creates spans, to the client being constructed. Pass it as an argument to `anthropic.NewClient`, where `provider` is a value such as the one returned by `sdktrace.NewTracerProvider`.

```go
client := anthropic.NewClient(
    option.WithTracerProvider(provider),
)
```